`_restored` ends the name of the database that receives a backup during a backup test of self-hosted Claude Managed Agents. That database exists to show whether the backup loads, and running a server on it is unsafe. The server would pick up the backup's unfinished turns and run them again, calling your inference provider and MCP servers. A deployment that uses the Files API faces one more risk, since the server could also delete the files that you have stored.